**A tool call after deploying a Claude Enterprise MCP tunnel change**

A tool call is how you test a Claude Enterprise MCP tunnel once a change has been deployed. The test follows the deploy steps for every install method: Helm, Argo CD, `kubectl apply` (including Kustomize) and Docker Compose. There is one exception. When another procedure sent you to the deploy steps, as the upgrade to a new release does, the instruction to test at this point doesn't apply.